**File staging for self-hosted Managed Agents sessions**

File staging is how session-specific files get into a self-hosted sandbox in Claude Managed Agents (beta). It has three steps:

1. Put file references, for example an S3 path or a commit SHA, in the session's `metadata` field.
2. Retrieve the session from your spawn script or `--on-work` handler (the script that `ant beta:worker poll --on-work` calls for claimed work), and read `metadata`.
3. Place the referenced files in the working directory before any tool runs.